**How `deniedModels` entries match**

Entries in Claude Code's `deniedModels` setting, a managed-only list of models to block that requires v2.1.283 or later, come in two forms. A family alias such as `"opus"` blocks every model in that family. A model ID such as `"claude-opus-5-5"` blocks that one version however it is spelled, dated IDs and provider-specific IDs included. Three values have no effect as entries: Claude Code ignores `best`, `opusplan` and `default` in this list.